How does a nightly job that has Claude check suppliers' holiday hours know when to quit? Its developer currently searches Claude's text for the word "done", which is unreliable.

Anthropic's example of a hand-written loop for the beta browser toolset (Python and TypeScript SDKs) uses two exits, and neither reads the prose. The first fires when a response has no `tool_use` block for the driver's toolset. The second is a ceiling of 10 requests:

```python
MAX_TURNS = 10

for _ in range(MAX_TURNS):
    response = client.beta.messages.create(
        model="claude-opus-5-6",
        max_tokens=1024,
        tools=[browser],
        messages=messages,
    )
    messages.append({"role": "assistant", "content": response.content})
    calls = [
        block
        for block in response.content
        if block.type == "tool_use" and block.toolset_name == browser.toolset_name
    ]
    if not calls:
        break
    # answer the calls, then append the results
```

`browser` is the driver, a subclass of `BetaAbstractBrowserToolset20260801`. TypeScript expresses the same exits as `for (let turn = 0; turn < MAX_TURNS; turn++)` and `if (calls.length === 0) { break; }`.